Renaming a configuration key across a codebase calls for finding the relevant files, searching them for the old name, opening the matches and changing them. Claude can cover those steps with glob, grep, read and edit, and it has write for producing a new file. In Claude Managed Agents (beta), these five actions are the built-in file operations tools, and they work on files located in the session's sandbox.